**Q: Is Anthropic's client-review skill only for quarterly reviews? Most of my client meetings are annual or come up on short notice.**

No, it covers those too. The client-review skill, part of the meeting-prep-agent plugin in the anthropics/financial-services GitHub repository, describes itself as meant for use before quarterly reviews, annual checkups or ad-hoc client meetings. Its description lists five trigger phrases: "client review", "meeting prep for [client]", "quarterly review", "prep for [client name]" and "client meeting". Only one of those five mentions a quarter. For an annual checkup or a meeting booked on short notice, "client meeting" or "prep for" followed by the client's name matches the listed triggers.